**Why Bedrock access from Office depends on Entra sign-in**

On the Bedrock path, the Claude Office add-in relies on the user's Entra ID token, which serves as the web identity presented to AWS STS. The add-in acquires that token only with Entra single sign-on turned on in the manifest, so a Bedrock manifest is generated with `entra_sso=1`. Two more values go in alongside it: the AWS region, under `aws_region`, and the role to assume, `arn:aws:iam::<account>:role/ClaudeBedrockAccess`, under `aws_role_arn`.